**I have several `ant` profiles and worry about applying my agents config to the wrong Anthropic workspace. Is there a safety check?**

Set `workspace_id` in the provider block of the configuration that manages Claude Managed Agents resources in your newly created workspace. The Anthropic Terraform provider (beta) then stops if the credential acts anywhere else:

```hcl
provider "anthropic" {
  organization_id = var.organization_id
  workspace_id    = var.workspace_id
}
```

For a login, the setting is a check and doesn't pick the workspace; the credential does that. The exception, from provider 0.2.0, is an API key (not an Admin API key) that isn't scoped to a workspace, which acts in the one named. To get a login for the new workspace, run:

```
ant auth login --profile <new name> --workspace-id <id>
```